The owner of a small logistics company hears his developers say they want to reach large AI models through an AWS service, and he asks what that service actually is. They are talking about Amazon Bedrock. It is a fully managed service that makes leading foundation models accessible via an API, an interface through which a program sends requests. Its purpose, as Anthropic described it in August 2023, is to make it easier for businesses to build and scale applications based on generative AI. Anthropic gave this description when announcing, on August 23, 2023, that its Claude 2 model had become available on Amazon Bedrock, and it pointed readers to aws.amazon.com/bedrock/claude to learn more about building with Claude there.